**Rows from `/v1/organizations/analytics/cost` with hourly buckets look shuffled: 3 pm, then 10 am, then 4 pm. Do I need to sort them myself?**

They are ranked rather than shuffled. The beta Usage and Cost Analytics API orders rows by `order_by`, largest first, so setting a bucket width doesn't by itself mean date order.

Ask for a time series by combining the bucket width with `order_by=time`. That returns the newest bucket first, and `order=asc` flips it to oldest first:

```
time_bucket_width=1h&order_by=time&order=asc
```

Remember that `time_bucket_width` makes `ending_at` required, and that empty buckets produce no row, so the ordered series can skip hours. The same parameters work on Claude's `/v1/organizations/analytics/usage` endpoint.